`builtinBrowserClientCertificateHosts` lists the sites that receive a client certificate from Claude Desktop's built-in browser and preview panes, and device management sets it. Claude Desktop v5.11492.0 (2026-11-12) made this list the condition for sending a certificate and marked the change as breaking. A site that requires a client certificate stops loading in those panes until it is listed. Use the value `*` behind a proxy that asks for a client certificate on every site.